In late May 2026, a team running a real-time sales call coach relies on the quicker output option for Claude Opus 4.6. They are planning their next model change and also considering a move to Amazon Bedrock.

The option is fast mode, a research preview that generates output tokens significantly faster at premium pricing. On May 28, 2026, fast mode for Claude Opus 4.6 was deprecated, with removal set for approximately 30 days later. The migration targets were fast mode for Claude Opus 4.8 or fast mode for Claude Opus 4.7.

Platform choice matters for the first target. Fast mode for Claude Opus 4.8 launched as a research preview on the Claude API only. The team could not, at that launch, get Claude Opus 4.8 fast mode on Amazon Bedrock, so choosing it meant calling the Claude API.